Yuki, who owns a small print shop, has one worry about a stack of rejections going out at once: the bindery operator she liked might have been sorted into the wrong pile. A summary reading only "31 declines" would never show her that.

The hiring-screener skill in Anthropic's Small Business plugin tells Claude to name every recipient, including the declines, in the list it shows the owner for approval before sending. A bare count is unauditable, the skill says, and the whole point of the approval step is that the owner can spot a name in the wrong group. In its example, the 31 declines begin "Alvarez, Brennan, Cho, Deng, Ferro" and point to a full list below.

The skill notes that a misdirected rejection cannot be recalled, so Yuki's chance to catch the error comes while she reads those names.